An event planner who also scripts, Marguerite wants Boston's weather inside a shell script. A hosted Model Context Protocol (MCP) server already offers a `get_weather` tool over HTTP, and so far she has been copying its answers out of a browser window by hand.

One command with the MCP Inspector's CLI client, its scriptable and machine-readable mode, does the job:

```bash
npx @modelcontextprotocol/inspector --cli https://api.example.com/mcp --transport http \
  --method tools/call --tool-name get_weather --tool-arg city=Boston --format json | jq .result
```

Here `--cli` selects the CLI client, and the URL with `--transport http` identifies the remote server. The flag `--method tools/call` asks for a tool call, `--tool-name get_weather` names the tool, and `--tool-arg city=Boston` supplies its argument. With `--format json` the output is JSON, which the pipe hands to `jq .result` to pick out the result. Marguerite swaps in her server's real URL for the example one.